**What are `input_transformations` part of, and can I use them with Claude on Microsoft Foundry?**

`input_transformations` and `thinking.block_binding` together make up Claude's thinking block-binding controls. One beta enables them, `thinking-binding-controls-2026-08-01`, and it is available under that name on the Claude API, Claude Platform on AWS, Amazon Bedrock and Google Cloud Vertex AI.

For Foundry, the status is unconfirmed, meaning support hasn't been verified in either direction. Don't design a Foundry integration on the assumption that the header will be accepted. The approach wherever the header gets rejected is strip-and-retry, so include that path in any code that may run against Foundry.